**Briefing: The Resy Plugin on the Claude Marketplace**

Resy is a restaurant reservation plugin listed on the Claude marketplace at claude.com/marketplace/plugins/resy. The page presents Resy as something a person can add to Claude, and it carries an "Add to Claude" link that opens in a new tab. Beneath the name is the tagline "Find and book restaurants instantly."

*Purpose and coverage.* The two verbs in the tagline match the two jobs that the listing assigns to the plugin: discovering restaurants and booking reservations at them. The geographic scope given in the listing is the United States, with reservations described as available across the country.

*What the user does.* By the listing's account, the starting point is the user sharing what they are looking for. Three actions then follow: browsing top restaurants, checking availability in real time, and securing a table.

*Claims about speed.* The listing uses the word "instantly" in the tagline and again in the description, and it says that a table can be secured "in seconds." These are the listing's own descriptions of the plugin.

*Occasions.* Two kinds of outing are named as examples, a last-minute dinner and a special night out. In either case, the listing says, "Resy helps you get a seat at the places you love."